**`UserPromptSubmit` hook event**

`UserPromptSubmit` is one of the per-turn hook events in Claude Code. Hooks are handlers, such as shell commands or HTTP endpoints, that Claude Code runs automatically at points in its lifecycle. This event fires once a prompt has been submitted and before Claude processes it. From that position a handler can do three kinds of work: supply extra context based on the prompt or the conversation, validate the prompt, or block certain types of prompts.